**How much does the choice of model change answer quality?**

Amara manages a product team building question answering over appliance manuals. Two engineers disagree about whether switching models would matter, and she wants recorded evidence. The Claude Cookbook guide "Retrieval augmented generation" (July 2, 2024) includes an end-to-end comparison made with Promptfoo, an open source LLM evaluation toolkit.

In that recorded run, Claude 3.5 Sonnet (label "3.5 Sonnet: T-0.0") was the best performing provider, meaning model setup under test, with an average score of 85.00%. Claude 3 Haiku ("Haiku: T-0.0") was the worst at 78.00%, seven points lower. Only these two were compared.

The figures describe those two models on the guide's test cases. Amara's team can re-run the Promptfoo eval for new numbers, which overwrites `data/end_to_end_results.json` with results for the models in `promptfooconfig_end_to_end.yaml`.